**Planning our move to API version `2026-10-21`. One service sends a gateway token and a Claude API key together. Is bumping the SDK package enough?**

Not if it's written in C#, Go or Java: that service needs a code change too. The Anthropic C# SDK v12, Go SDK v1 and Java SDK v2 sent both the API key and the authentication token when a client had both, each in a header of its own. In C# v13, Go v2 and Java v3 the key and the token share a header, so a client holds a single credential and configuring two is an error. Set `X-Api-Key` yourself as an extra header, keep the token going out in `Authorization`, and have the gateway remove its `Authorization` header before forwarding, since the Claude API expects one credential per request.